`client.messages().batches().list()` lists Message Batches in the Claude Java SDK. Each Message Batch is a collection of Messages API requests submitted to the Batches API for asynchronous processing. Calling `.autoPager()` on the result of `list()` iterates over the batches, and `forEach` then runs code for each one. This line prints the ID of each batch:

```java
client.messages().batches().list().autoPager().forEach(b -> System.out.println(b.id()));
```